# Reading the poll health of the Claude Code self-hosted orchestrator

In a Claude Code self-hosted environment (public beta on Team and Enterprise plans), runners execute cloud sessions on your hosts, and an optional orchestrator starts runners as sessions queue. The orchestrator polls Anthropic for spawn requests, and several of its Prometheus series describe the health of that polling.

The orchestrator publishes metrics at `GET /metrics`, on the port that also answers `/healthz`. That port is `--health-port`, 8080 by default, and the runner follows the same arrangement. Every orchestrator series begins with `claude_code_self_hosted_orchestrator_`. One of them, `claude_code_self_hosted_orchestrator_info{version,pool_id,orchestrator_uuid,hostname}`, always has the value `1` and carries its information in the labels. The `pool_id` label holds the environment ID.

Three series describe polling, each from a different angle:

- **`claude_code_self_hosted_orchestrator_connected`** reports the latest result. It is `1` after a successful poll and `0` after a failed one, regardless of how the poll failed.
- **`claude_code_self_hosted_orchestrator_last_poll_age_seconds`** reports the time since the last attempt, successful or not. The runner's `last_poll_age_seconds` counts from the last success, so the two names match while the meanings differ. An orchestrator that keeps failing its polls can show a low age, which is why this gauge belongs next to `connected`.
- **`claude_code_self_hosted_orchestrator_poll_errors_total{error_kind}`** accumulates PollSpawnHints failures as `transport`, `timeout`, `5xx`, `429`, or `4xx`. All five series exist from process start, and the alert condition is `rate(...[5m]) > 0`.

The age threshold also differs from the runner's. The orchestrator's poll loop waits on hook execution, so a flat 60 seconds is too tight. Alert above `--hook-timeout` plus a margin, which is around 90 seconds at defaults.

A related counter, `claude_code_self_hosted_orchestrator_nack_errors_total{error_kind}`, arrives with Claude Code v2.1.348 or later. It uses the same five kinds for spawn failures that the orchestrator couldn't report to Anthropic.